`fromEnv()` on `AnthropicOkHttpClient`, in the Anthropic Java SDK, resolves Claude API credentials from the environment with no arguments. It accepts three kinds of credential: `ANTHROPIC_API_KEY`, or `ANTHROPIC_AUTH_TOKEN`, or a profile from `ant auth login`. Any one of them can supply the credential for the Java client.

```java
AnthropicClient client = AnthropicOkHttpClient.fromEnv();
```